Marcus, a sales manager on a Claude Team plan, keeps draft territory assignments in a tracker that Claude built as an artifact. He wants four regional leads to review them before the announcement. His idea is to share the tracker with everyone in the organization and send the link to those four only, assuming no one else will get in.

That assumption is wrong. On Team and Enterprise plans, sharing a Claude artifact with everyone in the organization lets anyone there open it, even people who were never sent the link. Before choosing that option, the owner should check what the artifact contains, including the saved entries people have typed in.

Since only four people should see this tracker, Marcus clicks Share and adds just those leads by email.